**Same setting name, two meanings: profile file and Terraform provider block**

Choosing the workspace to sign in to is a job for the credential, and a profile file does it with a setting called `workspace_id`. Pinning the Anthropic Terraform provider is a separate job, even though the names match. Neither a profile's `organization_id` and `workspace_id` nor the federation variables `ANTHROPIC_ORGANIZATION_ID` and `ANTHROPIC_WORKSPACE_ID` carry over into the provider's arguments. To set those arguments, write them in the one location that the provider reads for them, the provider block.